**If I upload a Skill through the Claude Skills API, it's private to me until I share it, right?**

No. Distribution through the Skills API, the interface for uploading and managing Agent Skills programmatically, is scoped to the workspace. A Skill you upload is available to all members of that workspace.

Treat the upload as a deployment step. Security review and evaluation should come first, since uploading gives workspace-wide access. After deploying, document the Skill in your internal registry with its purpose, owner, and version.

One platform is an exception: sharing works differently on Claude Models on Google Cloud (Anthropic managed), so do not assume the workspace-wide rule describes that platform.